At a board game publisher, the developer who connects Claude to the playtest database needs a fresh signing authority that serves nothing else. The install was originally given its own signing certificate and key.

That matches the Claude Enterprise MCP tunnel procedure for replacing your own certificate authority (CA). In a new, empty directory, with OpenSSL 3, create a CA for this tunnel only:

```bash
(umask 077; openssl req -x509 -newkey ec -pkeyopt ec_paramgen_curve:secp384r1 \
  -pkeyopt ec_param_enc:named_curve -nodes -sha384 -days 1825 -keyout ca.key -out ca.crt \
  -config <(printf '%s\n' '[req]' prompt=no distinguished_name=dn x509_extensions=ca \
    '[dn]' 'CN=MCP Tunnel CA' '[ca]' basicConstraints=critical,CA:TRUE,pathlen:0 \
    keyUsage=critical,keyCertSign,cRLSign subjectKeyIdentifier=hash))
```

The command writes `ca.crt` and `ca.key`. The key doesn't stay in that directory for good. Once the new server certificate has passed its check and the proxy has been restarted or reloaded, move `ca.key` into your secrets manager.